**Q: New to the Claude for Government admin console. How do I add a routing rule, and how do I get rid of one?**

A routing rule places matching people in an organization. To create one in Claude for Government, choose the match type (this step is for sign-in rules), pick the value, select the target organization, and click **Add rule**. The new rule lands at the bottom of the list. Since the first match from the top wins, reorder it afterward if it needs a different priority.

To delete a rule, click **Remove** beside it and confirm. Removing or reordering rules can move people who already belong to an organization, so consider who is affected first.